The system prompt marker is a stand-in message in Claude Compliance API transcripts of local sessions, the sessions that users in Claude Enterprise organizations run on their own machines. The real system prompt is never returned. The marker normally occurs once per session and is absent when a session has no available content.

```json
{
  "type": "compliance_local_session_message",
  "id": "clsm_01J4KpLmNoPqRsTuVwXyZaBa",
  "role": "user",
  "model": null,
  "created_at": "2026-07-09T14:02:11Z",
  "provenance": {
    "type": "synthetic_marker"
  },
  "content": [
    {
      "type": "text",
      "text": "[system prompt content not shown]",
      "truncated": true
    }
  ]
}
```